Every quarter, Ken has to tell his agency's leadership which teams use Claude for Government and roughly what it costs. He has been asking each organization's owner for numbers and pasting their replies into a spreadsheet.

As a tenant administrator, someone who manages the deployment across every organization, Ken can use the Analytics page of the tenant admin portal instead. It shows usage and estimated spend broken down by organization, member, product, or model. For the leadership summary he would view the figures by organization, and for a follow-up question about which models are in use he would view them by model. The page lets him download the figures as CSV files, which he can bring into his spreadsheet. The spend it shows is an estimate, so his report should label it that way.